When Go code needs an organization's workspaces as a page, the request is GET /v1/organizations/workspaces and the result is `*pagination.Page[anthropic.BetaWorkspace]`. The Anthropic Go SDK exposes this as the beta method `client.Beta.Organization.Workspaces.List`. For a single workspace, the path becomes /v1/organizations/workspaces/{workspace_id}. Fetching it is a GET through `Get`, with `anthropic.BetaOrganizationWorkspaceGetParams`, and modifying it is a POST through `Update`, with `anthropic.BetaOrganizationWorkspaceUpdateParams`. Those two calls give back one `*anthropic.BetaWorkspace`.

```go
page, err := client.Beta.Organization.Workspaces.List(ctx, anthropic.BetaOrganizationWorkspaceListParams{})
ws, err := client.Beta.Organization.Workspaces.Get(ctx, workspaceID, anthropic.BetaOrganizationWorkspaceGetParams{})
// params is an anthropic.BetaOrganizationWorkspaceUpdateParams
ws, err = client.Beta.Organization.Workspaces.Update(ctx, workspaceID, params)
```